`claude_tag_metrics.active_message_count` appears in rows returned by List User Activity (`GET /v1/organizations/analytics/users`), a Claude API endpoint for Claude Enterprise organizations that requires the `read:analytics` scope. It gives the number of the user's Slack messages that made them active in Claude Tag. Four kinds qualify: @-mentions, direct messages, group direct message asks, and thread posts that Claude answered. Any other Slack message is left out. The surrounding `claude_tag_metrics` object covers users who have linked a Claude account and is omitted on deployments that do not offer Claude Tag reporting.